**We keep everything in Notion, and my business partner likes Canva. Can the business-pulse brief go there, and what if one of them isn't hooked up?**

Both are supported. When the owner's stored preference is docx, md, notion or canva, the business-pulse skill in Anthropic's small-business plugin delivers the same content in that form. For docx or md, that is a DOCX or markdown file. A Notion page is created through the connector at a named destination and never overwrites anything. A Canva Doc is a new design on each run, named with the date, and tables become lists. If Notion or Canva is not connected, Claude falls back to the visual HTML artifact and says that this is why.